Consultations went from most tasks to only a few after a single setting changed, in an Anthropic measurement on SWE-bench Pro using earlier Claude models. With the advisor mostly unused, the two-model setup fell behind the executor model working alone at its default effort. The setting was the executor's effort level, which had been lowered. Restoring the executor's effort is the recommended response when the consult rate in an advisor pairing collapses.